A web developer keeps two projects on his home computer, a shop front and a blog. He starts a Claude Code Remote Control session in the shop folder, and later, from a connected client, he tries to move that same session over to the blog folder. It no longer works.

The behavior changed in Claude Code 2.1.321. Remote Control sessions now keep the folder they were started in, and a connected client can no longer move a session to another folder. The session he began in the shop folder therefore stays in the shop folder. To work on the blog, he needs a session that was started in the blog folder, so the folder is something to choose when the session begins.